**Deciding what an agent may do unapproved**

How much an agent can do before it needs approval is governed, in the Claude Agent SDK, by the session's permission mode. The option that sets it is `permission_mode` on Python's `ClaudeAgentOptions` and `permissionMode` on TypeScript's `Options`. For a switch partway through a streaming-input session, Python offers `set_permission_mode()` on `ClaudeSDKClient`, because Python's `query()` returns a plain iterator without control methods.

```python
async with ClaudeSDKClient(options=options) as client:
    await client.set_permission_mode("acceptEdits")
```